VideoDB's connector for Claude searches individual videos and searchable libraries by what is said or shown in them. Once matches are found, it cuts out the matching segments and can combine them into highlight reels, montages or compilations. The connector's marketplace listing groups these steps under the capability "Find moments and make clips."